**Q: Checking my understanding: with the Qt that comes bundled with the Zoom Video SDK for Linux, I have to link each `.so.5` file to a plain `.so` name, correct?**

Correct. If your app uses the bundled Qt, the Zoom plugin's Video SDK Linux guide calls for unversioned symlinks for five Qt5 libraries: libQt5Core, libQt5Gui, libQt5Network, libQt5Qml and libQt5Quick. Make them in `lib/zoom_video_sdk`:

```bash
cd lib/zoom_video_sdk
ln -sf libQt5Core.so.5 libQt5Core.so
ln -sf libQt5Gui.so.5 libQt5Gui.so
ln -sf libQt5Network.so.5 libQt5Network.so
ln -sf libQt5Qml.so.5 libQt5Qml.so
ln -sf libQt5Quick.so.5 libQt5Quick.so
```

Every line has the same shape: the existing versioned file ending in `.so.5` comes first, and the new unversioned link name ending in `.so` comes second.